A data architect is about to start a new project and has only rough notes. She needs a written plan that her teammates can build from, and since the team also works with an AI model, she wants the same document to be usable there too.

Among the lessons in Anthropic's webinar "Claude Code for Data Engineering" is how to construct requirements and design documentation through iterative dialogue with Claude, meaning that the documents take shape over repeated rounds of conversation. The documentation is structured for two kinds of reader: both human teammates and Claude sessions can act on it. For the architect, that means one set of requirements and design documents can serve her colleagues and Claude alike. The webinar is available on demand on claude.com.